**Q: Which guides are in the Capabilities part of the Claude Cookbooks? Just the list, please.**

The README of the `capabilities` directory in anthropics/claude-cookbooks lists seven guides:

1. Classification with Claude
2. Retrieval Augmented Generation with Claude
3. Retrieval Augmented Generation with Contextual Embeddings
4. Summarization with Claude
5. Text-to-SQL with Claude
6. Knowledge Graph Construction with Claude
7. Content Policy Enforcement with Claude

Two of the seven have retrieval-augmented generation (RAG) as their main subject. The first of those builds a RAG system from scratch, and the second improves one by adding relevant context to each document chunk before embedding it.